Two requests land on the desk of a university library's systems developer. The cataloging team wants Claude to use its metadata tools in one Slack channel. The director wants the staff handbook repository usable wherever staff talk to Claude.

Both are Claude Tag Bundles, named sets of access for Claude, attached in different places. Each attachment is called a Bundle target, and the place decides the reach:

- **Attached to a channel:** Claude can use the Bundle in that channel.
- **Attached to a workspace:** Claude can use the Bundle across the workspace, in public and private channels.

So the metadata Bundle gets a channel target on the cataloging channel, and the handbook Bundle gets a workspace target. Putting the metadata Bundle on the workspace would extend it to public channels too. Targets can be created with the Claude Tag API (beta, Claude Enterprise organizations only).